**Telling one file request from another**

Code that handles Claude's file requests cannot tell a read from an edit by the tool name, because the name is the same for all of them. The operation is given inside the `tool_use` block's `input` object: `command` is `view`, `str_replace`, `create` or `insert`, `path` names the target, and the remaining fields depend on the command.

```json
{"command": "insert", "path": "notes.txt", "insert_line": 0, "insert_text": "Title\n"}
```

All four operations belong to the text editor tool of the Claude Messages API, whose blocks carry `"name": "str_replace_based_edit_tool"`.